`content.type` inside a `web_fetch_tool_result` block tells you whether a fetch by the Claude API's web fetch tool worked. The value `web_fetch_result` marks success. The value `web_fetch_tool_result_error` marks failure and comes with an `error_code`. Either way the HTTP status is 200, and after a failure Claude receives the error result and carries on with the turn.

```json
{
  "type": "web_fetch_tool_result",
  "tool_use_id": "srvtoolu_a93jad",
  "content": {
    "type": "web_fetch_tool_result_error",
    "error_code": "url_not_accessible"
  }
}
```